**At what point do I actually use the MCP tools while drafting an evaluation, and what am I allowed to do with them?**

That happens in step 4, Read-Only Content Inspection, of the process in the mcp-builder skill's evaluation guide from Anthropic. Once you understand the API and tools, you call the MCP server's tools to identify specific content, such as users, channels, messages, projects or tasks, that can anchor realistic questions. Any tool that modifies state is off limits. The guide recommends parallelizing the step, with individual sub-agents each pursuing an independent exploration. Every sub-agent has to stick to operations that are read-only, non-destructive and idempotent, meaning repeating them has no additional effect.